A contributor to Anthropic's healthcare plugin has just patched the code that records contract findings. Her edit looks right on screen, but she wants proof that the running engine behaves differently, from request to stored result.

The anthropics/healthcare repository has a skill for this job, named `verify`, at `plugins/healthcare/skills/contracts/.claude/skills/verify/SKILL.md`. Its description reads: "Drive the contracts engine's runtime surface (the stdio MCP server) to verify changes end-to-end." The contracts engine is the local MCP server that ships with the plugin, owns the database and document extraction, and talks over standard input and output. The skill tells Claude how to exercise that server directly.

Its scope is limited to two places in the healthcare plugin: the `skills/contracts/` directory and `servers/documents/`. Her patch sits in `servers/documents/`, so it falls within what the skill covers.